A dental-office scheduling assistant just sent a new logo to Anthropic, and one clinic, seeing the unfamiliar artwork, asks whether it should disconnect and reconnect "to refresh things." The support reply should be no.

The assistant is a live Linked billing app (Claude Platform OAuth, in beta), meaning that each clinic links its organization and is charged for the requests billed to it. While Anthropic reviews a change, clinics that already linked remain linked, and those requests go on working. The clinic sees the new logo because a change applies the moment the Claude Console saves it, ahead of any decision.

Unlinking is the risky step. Until Anthropic approves the change, a customer who unlinks can come back only through someone on the app's **Test users** list, which holds up to 10 people.